**If I flatten my Agent Skill upload, do the stored file paths change? And why is there no `directory` on the version object to confirm it?**

The stored paths are the same whichever layout you upload. The current Claude Skills API lets `SKILL.md` sit at the root of the upload. Requests that send the `skills-2025-10-02` beta header are stricter: the files must be inside a top-level directory whose name matches the Skill's `name`.

The `directory` field belongs to the beta's version object, and the current API doesn't return it. Its value always equals the Skill `name`, so code that read `directory` can use the Skill's name instead.